**A first look at what can be added**

A graduate student named Ilse has used Claude Code in her terminal for two weeks while cleaning up simulation code. She has read that other people publish packaged extras, and she wants to try one this afternoon without studying how they are built.

Those extras are Claude Code plugins: directories of skills, agents, hooks, MCP servers, or other components that install as one unit. The quickest trial starts inside a Claude Code terminal session, where she types:

```
/plugin
```

She then opens the **Discover** tab and installs one of the entries. That tab shows the plugins offered by her marketplaces, the catalogs that list plugins and where to fetch them. An installed plugin runs its commands as her, so she should review one before installing it.